Probes and monitoring are the only inbound callers, and they use health port 8080 unless `--health-port` changes it. In the other direction, the machine needs DNS, port 443 to the Anthropic API, and whatever your platform requires for starting runners, with remaining destinations blocked if you choose to limit egress. The component with this network profile is the orchestrator for on-demand runners in a Claude Code environment that uses the self-hosted Agent Proxy, a public beta feature.